Early AI models could assist with drafting and research, but their output often needed significant cleanup, extra manual prompting, and editing before lawyers could use it. With source checking on top of that, those models by themselves did not save most lawyers time or produce better results. This assessment of legal AI before stronger models arrived comes from Cecilia Ziniti, who co-founded GC AI and serves as its CEO.